**Deleting the Claude for Government Web application can break sign-in**

Single sign-on can stop for an entire agency if an administrator deletes the retired web app's application from the identity provider, and taking individual users out of that application can stop theirs. The risk exists when Claude for Government still signs people in through the Claude for Government Web application. To find out first, look in that application for the **Redirect URI / ACS URL** listed on the **Single sign-on** card on the Identity and access page.